Lucas works in a monorepo. Claude ran a command that stepped into the `frontend` folder and launched a watcher, which kept running in the background. The next command executed from the repository root, and Lucas thought the shell had lost its place.

Claude Code does this on purpose. When a command containing `cd`, `pushd`, `popd`, or `chdir` keeps running in the background, the session's working directory stays where it was for later commands. The result spells it out:

```
Session cwd remains <dir>; directory changes made by the backgrounded command do not apply to subsequent commands.
```

A `cd` in the main session carries over only when its command exited 0, wasn't left running in the background, and ended inside the project directory or an additional working directory. Later work in `frontend` therefore needs its own directory change.